**Choosing a bucket name for EFS storage on Amazon S3**

Pick a fresh name when you plan an Amazon S3 bucket for Enterprise Frontier Safeguards (EFS) customer-owned storage, a beta feature that places Sealed Safety Data in your own cloud account. Reusing the name of a bucket you own today isn't allowed. Decide also which AWS account and region the bucket will be created in. All three values go into the Claude Console's **Connect storage** dialog after you choose **Amazon S3**: the AWS account ID, the AWS region, and the name, which belongs under **New bucket name**.